**Q: Is mabl a tool for writing application code? I assumed so because the plugin page mentions coding agents.**

No. The mabl plugin listing in the Claude marketplace describes mabl as a testing product, in its words "the test automation harness that closes the loop between application change and verified behavior." The emphasis in that description is on verifying how an application behaves once it has been changed. Coding agents come up because the plugin is mabl's MCP server, and the listing says it enables both you and your coding agents to author, coordinate, execute and maintain automated end-to-end test suites. The phrase about closing the loop is the listing's own characterization of mabl.